**Q: How is `content_sha` in a hillclimb state file computed? I guessed it's a hash of `state.json` itself.**

It covers the data files instead. In the hillclimb eval report of the Claude API skill, `content_sha` is a sha256 computed over the sorted (relpath, file-sha) pairs, where each pair is a file's relative path and that file's hash. The field belongs to the optional `source` provenance object in `state.json`:

```ts
source?: {
  path:         string,   // relative path of the data dir
  n_files:      number,
  content_sha:  string,
  generated_at: string,   // ISO 8601
}
```

When `source` is present, `report.html` displays this provenance as a grey header bar.